# Specification: executor service for computer and browser member calls

**Scope.** This service runs the calls that Claude makes to client toolsets on the Messages API, `computer_toolset_20260801` and `browser_toolset_20260801`. A client toolset is one `tools` entry, declared without a `name`, that exposes a fixed set of member tools. Anthropic defines each member's name, description and input schema. Execution of every call falls to this service.

**R1. Handler registry.** Handlers are registered per dated `type`. The `type` fixes the member names and new members arrive only with a new one, so the registry changes when the `type` string does.

**R2. Lookup key.** The key is the pair of `toolset_name` and `name` from the `tool_use` block. In Python:

```python
def handler_key(block: dict):
    return (block.get("toolset_name"), block["name"])
```

`("computer", "screenshot")` and `("browser", "screenshot")` map to different handlers. A custom tool that reuses a member name must not reach either.

**R3. Parameters.** Handlers read the member's parameters from `input`. No `action` field is present.

**R4. Streaming.** Each member's `input` arrives as one complete `input_json_delta`. Requests must not carry the `fine-grained-tool-streaming-2025-05-14` beta header, which the API rejects with an `invalid_request_error` for toolsets.

**R5. Ordering.** Several member calls in one turn form a batch action and run in order.

**R6. Results.** Member results echo `toolset_name`. Results for other tools do not.

**R7. Disabled members.** A member disabled in `configs` is removed from the tools Claude receives. If a call names it anyway, the service returns an error `tool_result`. When a deployment disables all members, the request builder omits the entry, because the API rejects a `configs` that disables every member.